Two colleagues at a publishing house are comparing agent libraries. One needs an agent that fetches house style instructions from a Model Context Protocol (MCP) server and runs slow batch conversions. The other needs an agent that authenticates with no person signing in.

Three official MCP extensions are involved: Skills over MCP (`io.modelcontextprotocol/skills`) for discovering skills and reading their instructions and supporting files, Tasks (`io.modelcontextprotocol/tasks`) for asynchronous execution of long-running operations, and OAuth Client Credentials (`io.modelcontextprotocol/oauth-client-credentials`) for machine-to-machine auth without interactive user login. According to the community-maintained MCP Extension Support Matrix, Microsoft Agent Framework has partial support for Skills over MCP and for Tasks, and Strands Agents has partial support for OAuth Client Credentials. Each colleague treats these entries as partial, and the second also checks the extension's specification and the `ext-auth` repository for the latest status.